**Can I generate my own ID for `tool_use_id`?**

I usually create a fresh identifier for every record my server sends, and I planned to do the same for tool results going back to the Claude API.

Don't create a new one. The `tool_use_id` field of a tool result block must match the ID of the original tool use block, which is the block in Claude's response that requested the call. Claude relies on that ID to connect your output to its request. Copy it from the response instead. In Python, when the tool use block is the second content item, the field is set like this:

```python
"tool_use_id": response.content[1].id
```

So if Claude's tool use block has the ID ab3, the result for that call carries ab3 too.